**Task budget sizing in four steps**

A task budget is the advisory token total Claude paces against in an agentic loop (Messages API beta, header `task-budgets-2026-03-13`, supported models only). To size one:

1. Run a representative sample of tasks with `task_budget` left unset.
2. Record the total tokens spent on each task.
3. Use the 99th percentile of those totals as the first budget.
4. Check how Claude's behavior changes, then move the number up or down.

The result reflects the actual distribution of task lengths instead of a guess or fixed default.